**Decision guide: is the clinical trial protocol skill for you, and where do you install it?**

*Does it fit the job?* Claude's Clinical Trial Protocol Draft Generation demo skill was designed for regulatory affairs professionals at pharmaceutical and medical device companies. It suits someone who has to draft clinical trial protocols and work out a regulatory pathway, and who wants to do so without writing code from scratch. Check the trial phase as well: from initial documentation about a new device or investigational drug, the skill follows regulatory guidelines to produce a first protocol draft for phase 2 or phase 3.

*Which installation route applies?* That depends on where you work with Claude and on your role.

| Your situation | Route |
|---|---|
| Organization owner on a Team or Enterprise plan, in Claude.ai | With the skills and code execution switches both on, open the organization's skills and plugins, select the add button at the top, and upload the skill zip file. |
| Individual Claude user, in Claude.ai | Open skills in Claude, select Add, choose the upload option, and select the skill zip file. |
| Claude Code user | Run two `/plugin` commands. |

In Claude Code, the marketplace is added first and the plugin is installed from it second:

```
/plugin marketplace add anthropics/life-sciences
/plugin install clinical-trial-protocol@life-sciences
```

The names differ between routes. The ZIP download for Claude.ai is `clinical-trial-protocol-skill`, while the Claude Code install command uses `clinical-trial-protocol@life-sciences`.